**Seems wasteful to throw away 90% of a schema-constrained response after a network blip. Can't I just ask Claude to finish it?**

No, not for that kind of request. The usual recovery method for Messages API streams, called capture-and-resume, saves the partial response and sends a continuation request so the model can carry on. Two kinds of stream are excluded from it: those using structured outputs and those using strict tools. When one of them is interrupted, don't continue from the partial output, however close to complete it looks. Discard what you received and send the same request again. In practice, your error handler should check whether the request used structured outputs or strict tools before deciding between a continuation and a full resend.